**Where keys, secrets and transcripts end up on disk**

Other sessions' code and transcripts, as well as the environment secret, can be found on the disks of Claude Code self-hosted runners and of the orchestrator that serves on-demand runners. The proxy's keys, along with whatever secrets it stores, sit on the disk of a separate VM. Because of those contents, a deployment of the self-hosted Agent Proxy, in public beta, has to protect all three: the proxy VM, the runner disks, and the orchestrator disks.